JIT + group mappings is the provisioning setup in Claude and Claude Console that combines Just-in-time provisioning with roles drawn from Identity Provider (IdP) groups. A user who belongs to at least one mapped group is provisioned at login and receives the highest-permissioned role among their group memberships. Roles and seat types follow group membership, updating at the user's next login. Users without group access cannot log in, though they remain in the list until a login attempt or manual removal.